An AI agent that abruptly starts preferring different tools, or produces output with altered characteristics, deserves investigation even if none of its individual actions sets off an alert. Noticing such shifts requires a baseline recorded during controlled deployment, against which drift in tool usage patterns, output characteristics, and decision distributions is measured. Anthropic's guide "Zero Trust for AI Agents" calls this tracking of actions against intended policies behavioral conformance.